Sofia looks after her team's build pipeline. She wants a CI job to start a deep cloud review of a branch and capture the results in the job log, with nobody typing at a prompt.

Claude Code has a subcommand for this. Ultrareview is its deeper review that runs in the cloud, and the way to run it from a script or CI job is:

```text
claude ultrareview
```

The subcommand waits for the findings and prints them to stdout, so her script can read the output once the review ends.

Ultrareview requires authentication with a claude.ai account, among other requirements. It isn't available on Amazon Bedrock, Google Cloud's Agent Platform or Microsoft Foundry. It also can't run for organizations with Zero Data Retention enabled, the HIPAA configuration applied to Claude Code and Cowork, or customer-managed encryption keys.